**`with_middleware()` and `resumption` for per-call control**

`client.with_middleware()` and the `resumption` request parameter change automatic resuming for a single call in the Anthropic Python SDK. Both assume a client that already has `BetaAutoResumeMiddleware`, the middleware that continues turns which stop early.

Adding another `BetaAutoResumeMiddleware` through `client.with_middleware()` sets other limits for that call, because the one added last is the one that applies. The `resumption` parameter switches the behavior off for one call when it is given this value:

```python
resumption={"type": "disabled"}
```